**Quick one from someone who lives in their calendar and jots everything in the scratchpad: which Wispr Flow tools does Claude get for those two things?**

The Wispr Flow integration for Claude lists three calendar tools and two scratchpad note tools. For the calendar, Claude has:

```
get_calendar_event
search_calendar_events
resolve_calendar_link
```

For scratchpad notes, it has:

```
get_scratchpad_note
search_scratchpad_notes
```

Each group pairs a `get_` tool with a `search_` tool, and the calendar group adds `resolve_calendar_link`. Together these five make up part of the 16 tools shown on the Wispr Flow page in the Claude marketplace.